**Q: I figured "skills" and "plugins" in Claude Cowork were two names for the same thing. Does the Claude Academy course treat them that way?**

No. "Introduction to Claude Cowork" on Claude Academy gives each its own lesson and its own purpose. Skills are presented as a way to teach Claude Cowork your way of working, in the lesson "Skills: Teach Claude Cowork your way". Plugins are presented as a way to encode a team's expertise, in "Plugins: Encode your team's expertise". Both lessons belong to the group "Make Claude Cowork yours", with skills first and plugins second. The two topics meet again later in the course, in a lesson called "Validating skills for plugins".